A gardener complains that a plant-care app's Claude assistant gave odd advice last week. The app's support engineer knows each customer is registered with Anthropic and hopes that record will show what was said.

It won't. That record is a user profile, the Claude Platform feature that lets Anthropic tell one end customer's requests apart from others, and it doesn't contain conversation content. A user profile holds two kinds of information. The first is whatever the app sent about the end customer when calling the Claude API, such as a name or metadata, all of it optional. The second is any program status or enforcement status that Anthropic sets.

If the app created the gardener's profile by sending `{}` to `POST /v1/user_profiles`, the profile carries no customer details from the app, and the prompts and replies are not part of it in any case.